**Q: Can a Linear issue turn into actual code?**

According to Linear's listing in the Claude Marketplace, yes. Linear is a product development system marked "Powered by Claude," and the listing names this capability "Move from issue to implementation." It has two parts: a team starts coding work on an issue, and then reviews the changes that result. The listing attaches a condition to the first part, saying that coding work starts on "well-defined issues." With Claude in Linear Agent, the listing adds, teams can build using context from their issues, projects, documents, and connected tools.